While testing a genealogy app, a developer watches Claude print an entire census extract to the terminal and fail, then try to edit a family-tree file under a misspelled name and fail differently. Her error handler recognizes neither case.

Both failures come from the Claude API's code execution tool, and each is specific to one of its two sub-tools. The bash sub-tool (`bash_code_execution`), which runs shell commands, returns the `error_code` `output_file_too_large` when command output exceeds the maximum size. The text editor sub-tool (`text_editor_code_execution`), which views, creates and edits files, returns `file_not_found` when a view or edit operation targets a file that doesn't exist.

Her handler should add these two codes next to the four that all sub-tools share: `unavailable`, `execution_time_exceeded`, `invalid_tool_input` and `too_many_requests`. For the census case, she can also prompt Claude to print only a few rows.